A developer at a translation-services platform starts planning a script to match the company's clients against a list from Anthropic. Then a colleague forwards a message in which Anthropic says that this platform's clients will send their own applications straight to Anthropic.

That message changes the route. Claude Platform has two paths for offering zero data retention (ZDR) to end customers, meaning a platform's own customers. In one, the platform runs the eligibility check itself. The other applies when Anthropic has told the platform that its end customers apply to Anthropic directly. Such a platform follows the process called "Let end customers apply for zero data retention" instead of checking eligibility. The matching script isn't needed: a platform on this path doesn't get the eligibility list, and a 404 error from the list request is expected.